**Practice problems: HTTP headers in Claude's OpenAI SDK compatibility layer**

Each problem assumes an official OpenAI SDK configured to call the Claude API, a setup Anthropic provides chiefly for testing and comparing models. Header handling matters only when your code reads or sets headers directly.

**Problem 1.** A gauge divides remaining requests by the request limit, reading `x-ratelimit-remaining-requests` and `x-ratelimit-limit-requests`. Which half breaks?

*Answer.* The denominator. `x-ratelimit-remaining-requests` is fully supported, but `x-ratelimit-limit-requests` is not returned. Read the request limit from `x-ratelimit-requests`.

**Problem 2.** Name the header that reports the token limit.

*Answer.* It is `x-ratelimit-tokens`. OpenAI's name for it, `x-ratelimit-limit-tokens`, does not appear on these responses. The matching remainder, `x-ratelimit-remaining-tokens`, keeps its OpenAI name and works.

**Problem 3.** A scheduler consults `retry-after`, `x-ratelimit-reset-requests` and `x-ratelimit-reset-tokens` to decide when to resume. How many header names need editing?

*Answer.* None, since all three are fully supported.

**Problem 4.** A health check fails any response lacking `openai-version`, and a latency panel plots `openai-processing-ms`. What happens?

*Answer.* The check fails every time and the panel stays blank, because the Claude API returns neither header.

**Problem 5.** Can the client go on sending `authorization`?

*Answer.* Yes, that header is fully supported. The OpenAI key must be replaced with a Developer API key from the Claude Console. If it is a personal or service account key scoped to the organization, each request also needs `anthropic-workspace-id`.